# Security assessment worksheet for a Docker Compose MCP tunnel (Claude Enterprise)

Anthropic supplies the Compose files for a Claude Enterprise MCP tunnel as a reference only. The engineer who deploys them is responsible for fitting them to the organization's security requirements, and this worksheet separates what the files already do from what must be checked on the host.

## Provided by the reference file

`setup`, `mcp-proxy` and `tunnel-client` each merge this block with `<<: *hardening`:

```yaml
x-hardening: &hardening
  user: "65532:65532"
  read_only: true
  security_opt:
    - no-new-privileges:true
  cap_drop:
    - ALL
  logging:
    options:
      max-size: "10m"
      max-file: "3"
```

The `mcp-proxy` service, which routes requests to your MCP servers, starts with `-config=/etc/mcp-gateway/config.yaml` and `-tunnel-domain=${TUNNEL_DOMAIN:?}`. Its volume list is limited to `./config/mcp-proxy.yaml`, `./data/tls.crt` and `./data/tls.key`, and each mount is read-only.

## To be confirmed by the assessor

The proxy performs no authentication of its caller. Any process able to connect to it can therefore reach the MCP servers behind it. Record a yes or no for each item:

1. The Compose file contains no `ports` entry for any service.
2. No container outside the stack is attached to the Docker network that Compose creates.
3. The set of people who can run processes on the host is limited.
4. Local edits have not given `mcp-proxy` a wider mount such as `./data:/data`. The proxy must not be able to read the certificate authority (CA) key or the tunnel's connect token.